**Looking for a credit token in a refused response**

A developer inspects a Claude API response that a safety classifier declined (`stop_reason: "refusal"`), expects a fallback credit token in it, and finds none. The thing to verify is whether the request used one of the fallback credit betas, since that is the condition under which the credit fields show up. With such a beta in use, the refusal's `stop_details` carries `fallback_credit_token`, together with a second field named `fallback_has_prefill_claim`.